Eval coverage limits what can be claimed for a Claude API cost lever. When a lever touches a code path that no eval exercises, the existing eval cannot validate it. The handling depends on the lever's kind. A free win, such as prompt caching or batch processing, which lowers spend without lowering output quality, can be measured there on cost only, and the report should say so. A tradeoff lever, such as lower effort, a budget or a different model, remains an unapplied proposal on that path.